**Q: I'm on Manual in Claude in Chrome, but the plan screen I used to get never shows up. Claude just asked me a question and got going. What happened?**

You're most likely in the Cowork side panel, where the side panel runs as a Claude Cowork session. The up-front plan is part of the classic side panel. In the Cowork side panel's "Manually approve" mode, Claude doesn't create a plan for you to approve before starting.

Instead, Claude may ask a question or two to clarify what you want, then begins work and asks for your approval before each action. For every request you pick one of three choices:

- Allow all for this website
- Allow this time only
- Deny